**After `budget_reached`, must I rebuild the whole Claude Managed Agents session, or can my script get it going again?**

There is no need to rebuild. Work paused at `budget_reached` resumes when a budget update sent to `POST /v1/sessions/$SESSION_ID` is accepted. The updated cap has to exceed the list cost the session has consumed so far. For a session that stopped at a $25.00 cap, this raises it to $40.00:

```bash
curl -X POST https://api.anthropic.com/v1/sessions/$SESSION_ID \
  -H "Content-Type: application/json" \
  -H "x-api-key: $ANTHROPIC_API_KEY" \
  -H "anthropic-version: 2026-10-21" \
  -H "anthropic-beta: managed-agents-2026-04-01" \
  -d '{ "budget": { "type": "limit", "max_list_cost": { "amount": "4000", "currency": "USD" } } }'
```

The amount is an integer string in cents, and the currency must be USD. The `anthropic-beta` header is there because Managed Agents is a beta feature.